Which latency change should be tested when, given a Claude API workload and an eval? Start with caching. Then vary model, effort and thinking together in a single sweep. Give each leftover change one measurement after that, and only then switch groups of them on together, using the strongest model, effort and thinking settings that the sweep turned up. This sequence is the testing order that the measured search follows in its third and fourth stages.